**Which Claude models work with Resumable Messages? I assumed it was Opus only.**

Several model families are covered, not just Opus. Resumable Messages, the Claude API beta for resuming a paused turn with a token (header `resumption-2026-10-08`), supports these 14 model IDs:

- Fable: `claude-fable-5-2`, `claude-fable-5-1`, `claude-fable-5`
- Mythos: `claude-mythos-5-2`, `claude-mythos-5-1`, `claude-mythos-5`
- Opus: `claude-opus-5-6`, `claude-opus-5-5`, `claude-opus-5`, `claude-opus-4-8`
- Sonnet: `claude-sonnet-5-6`, `claude-sonnet-5-5`, `claude-sonnet-5`
- Haiku: `claude-haiku-5-5`

Note that `claude-opus-4-8` is the only 4.x model on the list, and `claude-haiku-5-5` is the only Haiku model. Check your exact model ID against these before adding `resumption` to a request.